**Hypothetical: credentials for a role with only `AnthropicInferenceAccess` leak. What can the holder not change on Claude Platform on AWS?**

That AWS managed policy has no grant for creating or deleting files or for mutating workspaces. It cannot manage skills, user profiles, encryption keys or telemetry destinations. Claude Managed Agents write actions are absent as well, so the holder cannot create, update, archive, delete, process or rotate anything there.

Weigh that against what the policy does allow. The holder can run synchronous and batch inference, cancel or delete batches, and count tokens. Through the `Get*` and `List*` wildcards, the holder can also read content in every workspace, including file contents and session conversation history.